**Q: I've been treating `repo_count` as everything an agent proxy profile can see on GitHub. A colleague says that undercounts. Who's right?**

Your colleague is. `repo_count` covers only repositories that the Claude Code agent proxy profile can read and write to. Read-only repositories are reported separately in each `github_access` entry of the Compliance API's `ccr_agent_proxy_profile_created` activity.

`read_only_repo_ids` lists the numeric GitHub IDs of repositories the profile can read but not write to. These do not appear in `repos` or `repo_ids`, and `repo_count` does not include them. The list holds at most 100 IDs, so take the full number from `read_only_repo_count`. That field is not included when there are no read-only repositories, so your parser should expect it to be missing in that case.